**Q: Since Artemis is an AI security product, I assume it pools customers' data and trains models on it. Is that how it works?**

It isn't, according to Anthropic's case study on Artemis, the cybersecurity startup whose platform is built on Claude. Every Artemis customer runs in a SOC2-compliant dedicated single-tenant environment, so each customer has an environment of its own rather than a shared one. The case study states two further points about customer data: it is never shared across tenants, and it is never used to train models.